**When `addTools()` and `removeTools()` changes are sent (Anthropic TypeScript SDK)**

`BetaToolRunner.addTools()` and `removeTools()` (beta `inline-tools-2026-09-15`) queue their changes for delivery as a message. Everything changed while you handle one message is sent together as a single `role: "system"` message, in the order you made the changes, right after that turn's tool results. Changes made before you start iterating follow the initial messages. After a paused turn (`pause_turn`), the turn is sent back as it came, and the changes go out with the request after that. Changes still waiting when the run ends are never sent.